A sailing-route planner checks its chat size after every reply and launches a summary each time the size is over budget. Since the first summary takes a while, the next two turns launch more, and three are soon racing.

Background compaction on the Claude API (beta, `compact-2026-09-04` header, select models) calls for one outstanding compaction request at a time. Another must not start until the pending one has been swapped into the history or has failed. In Python, adding `pending is None` to the size check enforces this, where `pending` holds the running request's future.

Failure has a precise meaning here. A response whose `stop_reason` is anything other than `"compaction"` contains no summary. The planner keeps its full history untouched, clears `pending`, and may then begin a fresh compaction request.